**Runbook: replacing the agent behind a scheduled deployment that has async tools on**

Use this procedure when a Claude Managed Agents scheduled deployment runs with `async_tools` enabled (its agent keeps working while tool calls run) and you want it to use a different agent. The API checks model support when async tools are turned on for a deployment, and repeats the check when the agent changes while they are on.

**1. List the models that count.** Write down the new agent's model as it stands after any overrides. Add the model of each predefined agent that the new agent lists, including those that no run is expected to start. Leave the advisor off the list. Its model is not checked, and its thread isn't covered by the setting either.

**2. Try a session first.** In Python:

```python
session = client.beta.sessions.create(
    agent=NEW_AGENT_ID,
    environment_id=ENVIRONMENT_ID,
    async_tools={"type": "enabled"},
)
```

**3. Interpret a refusal.** A 400 with `error.details.error_code: "async_tools_unsupported"` has three possible meanings: some checked model lacks support, the feature isn't offered to you as the caller, or it isn't offered for this session's configuration. To get a working session, send the create again with `async_tools` removed, and tell the user that the session runs without async tools.

**4. Choose the deployment's setting.** If one of the new agent's models is unsupported, either fix the agent or turn the feature off with `{"type": "disabled"}`. A deployment accepts the field on update as well as on create.

**5. Expect the change at the next run.** Each run's session copies the deployment's value, so an edit takes effect from the following run and not in a session that already exists.